**Q: Those `mcp_tool_listing` blocks look like noise to me. I was going to strip them out before saving the history. Any harm in that?**

Leave them in. Under the MCP connector beta `mcp-client-2026-09-15`, on the Claude API and Claude Models on Google Cloud (Anthropic managed), these blocks lead a response whenever the API fetched a server's tool list, one block for each server fetched. Return that assistant message exactly as you received it, with the `mcp_tool_listing` blocks included.

The header has to travel with them: every request that carries such a block keeps `mcp-client-2026-09-15`. Handled this way, later requests reuse the list already in the conversation, and the API doesn't ask the MCP server for it again.